Two fields, `login_client_id` and `login_scopes`, configure terminal login on a self-hosted Claude Managed Agents server. They go in the issuer entry, the identity provider's block under `auth.issuers` in the settings file:

```yaml
login_client_id: 0oa1b2c3d4e5f6g7h8i9
login_scopes: [openid, cma-server.access]
```

`login_scopes` lists the scopes that the provider needs in order to issue a token whose `aud` claim is in the entry's `audiences` list. The servers must be restarted after the edit.